**Q: Before I ask Claude Cowork for a PRD, how do I give it my files? And where does the finished document end up?**

Set a working folder. Drag the files you'll use into one folder on your machine, then point Claude Cowork at it. For a PRD (product requirements document), that means your organization's PRD template, a recent PRD whose depth you like, and optionally any research notes on the problem. An example folder looks like this:

```
Product / prds
  prd-template.docx
  PRD-bulk-export.docx
  saved-views-research-notes.md   (optional)
```

Cowork reads from that folder and writes the new PRD back to it, so the draft appears alongside the template and the example it was based on.